**First project with Claude Managed Agents. How can I tell when the agent is busy, when it's my turn, and why it stopped?**

Watch the status events, which come at session level and at thread level. Claude Managed Agents (beta) uses `session.status_running` to say that the agent is actively processing, and `session.thread_status_running` to say that a thread began executing. Every session emits the thread event for its primary thread, so expect it even without a multiagent setup.

Your turn comes with the idle events. `session.status_idle` means the agent finished its current task and is waiting for input, while `session.thread_status_idle` means a thread finished its turn and is awaiting input. Both include a `stop_reason` field, and on `session.status_idle` that field indicates why the agent stopped.